# Briefing: measuring co-browsing help in the Form Completion Assistant

**Subject.** The Form Completion Assistant is a use case in the partner-built Zoom plugin in Anthropic's knowledge-work-plugins repository. It uses the Zoom Cobrowse SDK so that a support agent can view and guide a customer's form live.

**What counts as assistance.** In its workflow example, a customer stuck at Step 2 of a loan application clicks "Need Help?", gets a PIN and phones support. The agent opens a case and joins by entering that PIN.

**What gets recorded.** The use case sends one `"form_completion"` event:

```javascript
const metrics = {
  formType: "loan_application",
  assistanceRequested: true,
  assistanceDuration: 420, // seconds
  stepWhereHelpRequested: 2,
  completionRate: 1,       // 1 = completed, 0 = abandoned
  timeToComplete: 1200,    // seconds
  fieldsModified: 18,
  validationErrors: 2
};

analytics.track("form_completion", metrics);
```

**What to watch.** Four key metrics are named, and the first three are compared with and without assistance:

- Form abandonment rate is listed as 35% before assistance and 8% with it.
- Time to complete is listed as an average of 15 minutes without help and 8 minutes with it, labelled 47% faster.
- Error rate is listed as 3.2 errors per form without help and 0.8 with it, labelled 75% fewer errors.
- Customer satisfaction is given as a CSAT score of 4.7/5 and an NPS of +68, with no unassisted comparison.

**Caution.** These figures are illustrative. The use case cites no study or dataset behind them.